**What do message threads on the Claude API actually buy me, and what do I give up?**

You gain speed at the start of a response. Message threads, a beta feature, stop the conversation from being resent while a thread lasts, which lowers time to first token. Cost stays the same because the model still reads the whole conversation, so every request should still include `cache_control` for prompt caching.

The loss is in context management. Threads support neither compaction on demand nor most context editing. They accept one form of threshold compaction (compaction triggered at a token count) on the Claude API, Claude Platform on AWS and Claude in Microsoft Foundry.